**Must I hand-roll the request-and-result loop in Python for a custom browser driver?**

No, the tool runner in the Anthropic Python SDK can run that agentic loop. Open your driver, here `MyBrowser` (a subclass of the beta `BetaAbstractBrowserToolset20260801`), in a `with` block, and pass the instance in `tools`. With `stream=True`, iterating the runner yields streams, and `get_final_message()` gives you each message. Setting `run_tools_eagerly=True` lets a call start before the response ends. `backend` is your automation wrapper, and `url_policy` is your URL-checking function.

```python
from anthropic import Anthropic

client = Anthropic()
with MyBrowser(backend, url_policy=url_policy) as browser:
    runner = client.beta.messages.tool_runner(
        model="claude-opus-5-6",
        max_tokens=1024,
        tools=[browser],
        messages=[{"role": "user", "content": "Open iana.org and report its title."}],
        stream=True,
        run_tools_eagerly=True,
    )
    for stream in runner:
        print(stream.get_final_message())
```